**Q: I suspect HubSpot refuses a social post if its scheduled time has already gone by. Correct?**

Yes, according to the gotchas file of the canva-creator skill in Anthropic's Small Business plugin. It states that HubSpot rejects posts whose `scheduledAt` value, the post's scheduled time, is in the past, and returns a validation error.

The file explains how this arises: a content calendar is built on an earlier date, and the owner stages the posts only later, by which time some dates may have passed. In its example, the calendar is built on April 1st and the owner approves it on May 15th. Staging without a check then fails for a post dated "April 30th 10:00 AM", which returns a 400.